**Q: Could I make history compaction kick in at 30,000 tokens on our self-hosted Claude Managed Agents server?**

No, the minimum is `50000` tokens. The setting is `compaction.triggers`, which gives the context size, in tokens, at which a turn on a model compacts its history. It's keyed by model ID, so each model can have its own threshold, and each model that you list must support compaction.

Without an entry, the trigger is about 90% of that model's context window. The setting is file only, with no environment variable, so it goes in `compose.config.yaml` on Docker Compose or in the server Helm chart's `server.config` value on Kubernetes, followed by a restart of your servers.